One command installs the Claude API's command-line tool on Linux, on macOS and inside WSL (Windows Subsystem for Linux). It downloads a shell script from platform.claude.com and pipes it to `sh`:

```bash
curl -fsSL https://platform.claude.com/install/ant.sh | sh
```

On macOS there is also a Homebrew alternative, which uses the name `anthropics/tap/ant`:

```bash
brew install anthropics/tap/ant
```

Both commands install the same tool, the `ant` CLI, which you then run from the terminal as `ant`.